**Q: I've been assuming that Zoom's `workspace:write:admin` is just `workspace:write` applied to the whole account, with the same APIs. Is that accurate?**

Only partly. The classic scopes reference in the Zoom plugin for Claude (anthropics/knowledge-work-plugins) does describe `workspace:write:admin` as editing workspace reservation information for the account, but its API list is much longer. It includes the four APIs of `workspace:write` (create, update and delete a reservation, and update workspace settings) and adds these:

- creating, updating and deleting a workspace
- creating, editing and deleting a workspace asset
- adding, updating or deleting a Workspace floor map
- setting and deleting a desk assignment
- setting a Workspace Calendar Free/Busy Event
- checking in or out of a reservation

Check-in and check-out, for example, appear under the admin scope and are absent from the `workspace:write` list.